Memory import and export lets you transfer memory between Claude and other AI services. It works in both directions: you can import memories from other AI assistants into Claude, and you can export your Claude memory to keep as a backup or to migrate it elsewhere. The feature is experimental and remains in active development.